**Routines in Claude Tag: a scheduled pipeline digest**

A routine in Claude Tag is a task that Claude carries out on a schedule in a channel. With a CRM connected to the channel, a routine can post a pipeline digest or review drawn from that CRM every week, for instance each Monday. After it is set up, anyone in the channel can list the routine or disable it by name.